A newsroom's fact-checking agent gets swamped on election night. The developer has been guessing at the backlog by counting lines in server logs and wants a direct reading.

The agent uses a Claude Managed Agents (beta) self-hosted environment, where workers on the newsroom's servers long-poll a work queue held by Anthropic. That queue has a stats call, available three ways:

- SDK: `client.beta.environments.work.stats(environment_id)`
- REST: `GET /v1/environments/{id}/work/stats`
- CLI: `ant beta:environments:work stats`

In Python:

```python
import os
import anthropic

client = anthropic.Anthropic()
environment_id = os.environ["ANTHROPIC_ENVIRONMENT_ID"]
print(client.beta.environments.work.stats(environment_id))
```

The result includes `depth`, `pending`, `oldest_queued_at` and `workers_polling`. Because this is a control-plane call, it authenticates with `x-api-key` instead of the environment key and uses the `managed-agents-2026-04-01` beta header. The developer runs it from outside the worker host, which keeps the organization-scoped API key away from agent tool calls.